A bookkeeper at a small marketing agency reviews every software subscription. A colleague wants to add a contact-cleaning plugin to Claude for the agency's GoHighLevel work and may later want other plugins from the same maker. The bookkeeper asks whether each one will need its own plan.

MakeBox AI's listing for Contact Manager for GoHighLevel in the Claude marketplace addresses this in one line: "One MakeBox plan covers all the tools and all MakeBox plugins for GoHighLevel." By MakeBox AI's account, then, a single plan takes in the full set of MakeBox tools, which the company counts at more than 700 actions, along with every MakeBox plugin for GoHighLevel. A second such plugin would fall under the same plan as the first.